Bakery wholesalers use an order-summary tool whose developer wants to show a saved template whenever Claude is too slow. The question is what to catch and when it will appear.

In the Anthropic TypeScript SDK (`@anthropic-ai/sdk`), one slow attempt does not reach the calling code right away. When an attempt runs past the `timeout` option's limit, the SDK sends the Claude API request again, twice by default. Only if the final attempt also times out does it throw `APIConnectionTimeoutError`. That class extends `APIConnectionError`, so a handler for the broader class catches it as well. With default retries, the template may appear only after three timed-out attempts. Disabling retries makes the first timeout the last:

```typescript
const client = new Anthropic({
  timeout: 60 * 1000,
  maxRetries: 0
});
```